**Forcing, forbidding or allowing tool calls during sampling**

A Model Context Protocol (MCP) server can require at least one tool call before the model completes, ban tool calls outright, or leave the decision to the model. These three behaviors correspond to the modes `"required"`, `"none"` and `"auto"`, and `"auto"` is the default. The mode is set in `CreateMessageRequest.params.toolChoice`, as in this fragment that forbids tools:

```json
"toolChoice": { "mode": "none" }
```

The setting belongs to sampling, MCP's feature for requesting LLM generations via the client. Version 2026-07-28 deprecated it: new work SHOULD NOT rely on it, and existing implementations SHOULD integrate with provider APIs directly.